`agent_archived_error`, `environment_archived_error`, `vault_archived_error` and `vault_not_found_error` share one consequence in Claude Managed Agents (beta header `managed-agents-2026-04-01`). When a trigger of a scheduled deployment (an agent run on a cron schedule) fails with any of them, the deployment pauses. Here `agent_archived_error` refers to an archived subagent. Two other error types leave the schedule active. A run that can't have async tools fails with `session_creation_rejected_error` and causes no pause. A rate-limited trigger is recorded as `session_rate_limited_error` with no retry, and the schedule tries again at its next occurrence.